A backend developer at an insurance firm has been told to pull staff course records into an internal dashboard. He needs the exact address to call, and he wants to know whether his script could alter anyone's enrollment by mistake. The courses are on Claude Academy, and Anthropic's Admin API has one endpoint for their enrollment records:

```
GET /v1/organizations/academy/enrollments
```

The endpoint is read-only, so his script can retrieve records through it but cannot change them. It returns the enrollments, status, and completion dates of the organization's current members, for courses that count toward the organization. The call is open to eligible Claude Enterprise organizations, and it needs an Admin API key with the `read:academy` permission, which the organization's primary owner creates.